**`deployments.*`: two read permissions and six others**

The `deployments.*` group on Claude Models on Google Cloud (Anthropic managed) counts eight Google Cloud IAM permissions. Its read-only pair, `deployments.get` and `deployments.list`, appears in `roles/claude.viewer`, `roles/claude.user` and `roles/claude.admin`. The remaining six are `deployments.create`, `deployments.update`, `deployments.archive`, `deployments.run`, `deployments.pause` and `deployments.unpause`, and among the predefined roles they appear only in User and Admin. A caller lacking the permission that a route requires gets an HTTP 403 error from Google Cloud.